**Can we run the Claude Cowork pilot first and do the security review once we know it's worth keeping?**

Anthropic's guide "Deploying Claude across your organization" advises the opposite order: run the security review before the pilot, and finish it before users are waiting on it. The reason is that Claude Cowork reads local files and connects to enterprise systems. The guide expects a security team to want to understand three things: the data boundaries, the permission model for connectors, and the auditability options. On auditability, it points out that OpenTelemetry support lets admins export usage and tool activity to a backend such as Datadog or Splunk.